The `%pip install` cell of the MongoDB Atlas cookbook for Claude Managed Agents installs the notebook's Python dependencies:

```
%pip install -q "anthropic>=2.0.0" pymongo python-dotenv cryptography pyjwt
```

The Anthropic SDK drives Managed Agents through its beta surface, `client.beta.*`. `pymongo` is the host-side data path to MongoDB, and `cryptography` with `pyjwt` signs and verifies the recipe's AP2 mandates. The command fetches PyPI packages only. The notebook also imports the adjacent `mongodb_on_cma/` package and `utilities.py`, so it must be run from a clone of the repo.